Out of the box, Claude Code's auto mode classifier fills its repo and source-control entries with the working repository and that repository's configured remotes. Internal domains, cloud buckets, key internal services, and an internal package registry remain untrusted until someone adds them, since those entries begin as `None configured`. The six entries are Trusted repo, Source control, Trusted internal domains, Trusted cloud buckets, Key internal services, and Internal package registry, and they are called the trust slots of `autoMode.environment`.